An infrastructure engineer at a logistics company runs a gateway that internal services send their API calls through. A colleague's new Python agent calls the API directly, and she wants it to use the gateway like everything else.

The Claude Agent SDK handles this through the `env` option, which sets environment variables for the Claude Code process that runs the session. Setting `ANTHROPIC_BASE_URL` there routes the session's API traffic through the gateway:

```python
options = ClaudeAgentOptions(
    env={"ANTHROPIC_BASE_URL": "https://gateway.example.com"},
)
```

Python merges this value over the inherited environment. A TypeScript version must spread `process.env` into `env`, since TypeScript replaces the environment. Variables passed this way can also configure Claude Code itself, including tuning API timeouts and stall detection; both SDK references cover that under "Handle slow or stalled API responses."